**What interrupts the Legacy ZDR copy to a new internal organization?**

*While waiting for Legacy ZDR to show up on our newly created staff org, I'd like to finish the rest of the Claude configuration. No requests, only settings. Anything I shouldn't touch?*

Three settings changes stop the copy of Legacy zero data retention (Legacy ZDR) to a new internal organization, the one for your staff's use of Claude:

1. Setting up Enterprise Frontier Safeguards (EFS, in beta) in that organization.
2. Setting up a customer-managed key in that organization.
3. Turning off Anthropic Human Review.

Any one of them is enough, so postpone all three until Legacy ZDR is on. That includes EFS setup itself, even though EFS is why you created the organization.